# Troubleshooting: a Claude Code PostToolUse hook quits before it finishes

**Symptom.** A `PostToolUse` hook, which Claude Code runs right after a tool completes, stops early or never finishes. It happens when you send a message or interrupt while a tool call is in progress.

**First check: which key did you press?**

- **`Esc`** cancels the hooks immediately. If the hooks have to run, send your message with `Enter` or `Ctrl+Enter` instead.
- **`Enter`** only queues the message. The turn isn't interrupted, and the hooks get their normal `timeout`.
- **`Ctrl+Enter`** can end the turn. When it does so while a tool is running and that tool finishes, the hooks run on the result but have just 10 seconds.

**`Ctrl+Enter` behaved like `Esc`.** For these hooks the key acts as `Esc` in some cases. Two examples are a `!` command queued ahead of your messages, and background tasks being disabled, for instance through `CLAUDE_CODE_DISABLE_BACKGROUND_TASKS`.

**The hook died after 10 seconds despite a long `timeout`.** Once the 10-second window ends, Claude Code kills any command hook still running, and the hook's `timeout` value doesn't extend it. Setting `async: true` lets a longer command hook complete. In exchange, that hook can't block or rewrite the tool's result.

**The hook never started at all.** Check your Claude Code version. Before v2.1.319, interrupting the turn with a message meant the hooks didn't start, and a hook already running was stopped.